To make a GitHub repository available inside the container of a Claude Managed Agents session, the repository is mounted when the session is created. The Slack × Claude Managed Agents quickstart in anthropics/claude-quickstarts suggests this as one optional extension to its bridge. The `sessions.create` call receives `resources: [{type: "github_repository", ...}]`, where the ellipsis stands for remaining fields, so the resource type to remember is `github_repository`.